**Q: I sent a pile of tasks to my Claude Code project and went to lunch. Now there are several threads going. Is there some place that tells me which ones are stuck on me, so I don't have to open each?**

Yes, the Overview pane. In a Claude Code project (Projects are in public beta), threads are the separate sessions that Claude starts to do individual tasks, and Overview shows all of them at once, including which ones need you. It lists threads by state, with states such as ready for review, waiting on you, and working. The waiting-on-you group holds the threads that need your answer, and ready for review is where to look for pull requests you can go through.